**`ant beta:sessions` commands**

`ant beta:sessions` is the `ant` CLI command group for operating on and inspecting Claude Managed Agents sessions. It lists sessions (a paginated operation), fetches one by ID, archives, and deletes. Such calls are typically made from a terminal and not from application code. Below, `$SID` holds a session ID:

```sh
ant beta:sessions list --transform '{id,title,status,created_at}' --format jsonl
ant beta:sessions retrieve --session-id "$SID"
ant beta:sessions archive --session-id "$SID"
ant beta:sessions delete --session-id "$SID"
```